**What `run_turn(text)` does, step by step**

`run_turn(text)` carries one user message through to the end of the agent's turn in the Python reference client for Claude Managed Agents with async tools. It opens like this:

```python
def run_turn(text: str) -> None:
    message = {"type": "user.message", "content": [{"type": "text", "text": text}]}
    for event in client.beta.sessions.events.list(session.id, types=["session.status_idle"]):
        seen.add(event.id)  # seen: IDs of events already handled
    client.beta.sessions.events.send(session.id, events=[message])
```

Idle events from earlier turns are marked as handled first, so they can't end the new turn. The function then reads the event stream until the turn is over. Two limits apply: call it for a single turn at a time, and only on a session created by the same process.